Where should a new agent live? A farm-equipment maker has AWS footprints in N. California (`us-west-1`), Osaka (`ap-northeast-3`) and Oregon (`us-west-2`), and wants to run a maintenance-planning agent with Claude Managed Agents on Amazon Bedrock.

All three regions serve the Messages API, but Claude Managed Agents has a shorter region list of its own. It is available in 14 AWS regions:

- Asia Pacific: `ap-northeast-1`, `ap-northeast-2`, `ap-south-1`, `ap-southeast-1`, `ap-southeast-2`
- Europe: `eu-central-1`, `eu-north-1`, `eu-west-1`, `eu-west-2`
- Americas: `ca-central-1`, `sa-east-1`, `us-east-1`, `us-east-2`, `us-west-2`

Oregon is the only one of the company's three regions on the list; N. California and Osaka are absent. Claude Managed Agents also has its own endpoint, client and setup on Amazon Bedrock.